Reassignment is the habit that Claude Academy's playbook recommends keeping after a Claude rollout. Every quarter, and every time a champion moves teams, the organization asks who now owns each plugin and each scheduled task (a saved prompt that Claude runs on a schedule), then moves that ownership on purpose. Where the output has earned it, Claude's share of independent work widens. Where it has not, the task is pulled back to a person. The split drawn at pilot is a starting point that gets redrawn as evidence comes in.